Swapping one component across every bill of materials (BOM) is one of three bulk edits that a Claude marketplace listing says can be done from Claude. The other two are restructuring a catalog and posting a stocktake's adjustments in one go, a stocktake being a count of inventory. The listing belongs to Katana Cloud Inventory, inventory management software for product businesses.